**Claude Managed Agents and model retirement**

Claude Managed Agents (beta) doesn't move agents to a newer model. Migration is the developer's job, and it must be finished before the retirement date shown on the Model deprecations page. The changes cover four things that can use a model: agents (as their model or advisor model), agents listed by other agents, existing sessions, and scheduled deployments. Agents and lists get updated, sessions get replaced with new ones, and deployments get moved to the new agent version.